**`product_feedback_enabled`**

`product_feedback_enabled` is a Boolean returned by the Claude Compliance API endpoint `GET /v1/compliance/organizations/{organization_id}/settings`. It reports whether the organization allows members to share product feedback with Anthropic and receive user research invitations. The admin setting is "Product feedback and research" in Claude Team and Enterprise, and "Product feedback" in the Claude Console. Even when the value is true, feedback can be blocked for other reasons, such as a customer-managed encryption key. Rating Claude's responses is reported by a different entry, `claude_ai_feedback_collection_enabled`.